An accountant trying an AI analyst on her ledgers wants to see each shell command before anything executes. The assistant-ui quickstart for Claude Managed Agents, in Anthropic's claude-quickstarts repository, arranges this in its agent definition, `agents/spreadsheet-analyst.md`, whose toolset sets `bash` to:

```
permission_policy: always_ask
```

With that policy, when the analyst reaches for the shell the session does not run the command. It emits the `agent.tool_use` event describing the call, then parks, meaning it goes idle and waits for an answer:

```
session.status_idle { stop_reason: { type: "requires_action", event_ids: ["sevt_..."] } }
```

The `requires_action` stop reason tells the app that the session needs a decision, and the app shows her Allow and Deny buttons on the command's terminal card.